**Worked example: an agency takes on a bakery with the SearchAtlas Toolkit**

Suppose a marketer has just signed a bakery as a client and uses the SearchAtlas Toolkit, a plugin on the Claude marketplace. One possible order of commands follows.

**Step 1: Check the account.** The marketer runs `/my-account`. This overview lists all OTTO projects, brand vaults, Google Business Profile (GBP) locations, pay-per-click (PPC) campaigns, content artifacts and AI visibility projects across the marketer's SearchAtlas account, and it includes a quota summary. The list shows whether a brand vault, which holds a brand's data in SearchAtlas, already exists for the bakery.

**Step 2: Onboard the client.** Next comes `/onboard-client`, a guided wizard for bringing a new client into SearchAtlas. It has two paths. If the bakery already has a SearchAtlas brand vault, the wizard can pull the full brand data from it automatically. Otherwise the marketer takes the second path and builds a brand vault from manual input.

**Step 3: Study the business.** Running `/business-report` gives a deep dive on a single business. The command pulls OTTO project data, the brand vault, Site Explorer, GBP, PPC and LLM (large language model) visibility from SearchAtlas. It then presents a structured report with actionable recommendations.

**Step 4: Generate a site.** If the bakery wants a new marketing website, `/build-website` generates one from brand vault data via SearchAtlas Website Studio. The marketer is guided end-to-end, from brand intake through market research, design selection and content generation.